**Quick syntax check: is `advisor: "enabled"` enough in Claude Managed Agents, or does it need more?**

It needs more. The advisor, which a session can consult mid-turn, is configured as an object rather than a string. That object carries `type: "enabled"` and, next to it, a `model` field. Placement matters too: the object is nested inside `multiagent`.

```
multiagent: {
  ...
  advisor: {type: "enabled", model}
}
```

The `...` marks the rest of your `multiagent` settings, and `model` is where you supply the advisor's model. This nested field is separate from the agent's own `model`, which is a top-level field on `POST /v1/agents`. An agent with an advisor therefore has a `model` at the top level and another inside `advisor`.